**Why one round of tool calls is not enough**

A single reply from Claude (`claude-haiku-5-5` in the example Kotlin MCP client) may ask for multiple tools, and reading their output may prompt further requests. A Model Context Protocol (MCP) client therefore has to loop instead of handling one call and stopping. Each pass runs all the requested tools and returns their results together in one message. Looping ends at the first answer that contains no tool calls, or after 10 rounds. In the Kotlin client, built on protocol version 2025-11-25, this logic sits in `processQuery` and the limit is `MAX_TOOL_TURNS`.

```kotlin
repeat(MAX_TOOL_TURNS) {
    // collect tool_use blocks, run them, send the results, call Claude again
}
```